**`session.error` events in Amazon Bedrock sessions with S3 resources**

`session.error` is the event that reports problems in a Claude Managed Agents session on Amazon Bedrock (beta) that has an `s3_mount` or `s3_object` resource. It is used for a mount that failed, a copy that failed, and a `working_directory` that cannot be created. Those are not the only possibilities: the event can report other causes too, so code that handles it should not assume the S3 setup is always at fault.